**I'm new to patent litigation and keep hearing about "claim charts." What are they, and why do people get excited about AI doing them?**

A claim chart is a table that takes each element of a patent claim and maps it against earlier inventions or products. The interest comes from how long the work used to take. Done by hand, a single chart meant days of reading, citing and formatting. According to Anthropic's case study on Solve Intelligence, a company that builds patent AI with Claude, the same comparison of a patent with earlier inventions and products now yields a strong first pass in minutes. That output is a first pass: the attorney still reviews it and makes every call.